**Two Projects with the same name after an import**

Lucia, a grant writer, already had a Project called "Spring Appeal" in her nonprofit's third-party (3P) deployment of Claude Desktop. The history she was importing contained a Project with that name too, and she planned to sort the sessions out by hand afterward.

The import wizard can do it for her. Claude Desktop v1.44121.1 (2026-09-02) added a Duplicates step for 3P deployments, shown when an imported Project has the same name as one the user already has. The step offers to merge the imported sessions into the existing Project and remove the duplicate.

Lucia picks the merge and ends up with one "Spring Appeal". If she leaves the duplicate in place during the import, the Projects page offers the same merge.